**A quick call from the terminal**

Mei wants to try changing a workspace's cap by hand before she wires it into her team's tooling. She has an API key and a shell, and needs a working command.

Set Workspace Rate Limits, part of the Claude API's beta organization API, can be called with curl:

```bash
curl https://api.anthropic.com/v1/organizations/workspaces/$WORKSPACE_ID/rate_limits/$RATE_LIMIT_ID \
    -H 'Content-Type: application/json' \
    -H 'anthropic-version: 2026-10-21' \
    -H "Authorization: Bearer $ANTHROPIC_API_KEY" \
    -d '{"limits": [{"type": "fast_itpmca", "value": 0}]}'
```

`$WORKSPACE_ID` is the workspace, and `$RATE_LIMIT_ID` is the `id` of the organization's rate-limit entry. The key travels as a Bearer token in the `Authorization` header, and the `anthropic-version` header is optional. As written, the body sets the `fast_itpmca` override to 0, so Mei should substitute the type and value she wants. Sending `null` later clears the override.